**System prompt instructions that increase tool use**

The system prompt of a Claude API request can shift how readily a model such as Claude Opus 5.6 calls tools under the default `tool_choice` of `{"type": "auto"}`, where the model decides each turn whether to use a tool. A light instruction increases tool use:

```text
Use the tools to investigate before responding.
```

A stronger wording pushes further in the same direction:

```text
Always call a tool first before responding.
```

These instructions fit the case where tool calls aren't happening when you expect them.